The `/sandbox` command in Claude Code has a **Config** tab, and the **Writes denied** row on that tab shows more paths where writes from sandboxed shell commands can fail in your session. It is useful because Bash sandboxing can fail writes to configuration files such as `.git/config` and `.mcp.json` even inside your working directories, and the row reveals paths beyond those familiar examples.

```
/sandbox
```